**The anatomy of an Agent Skill**

An Agent Skill is a package of instructions, metadata, and optional resources that Claude uses automatically when a request calls for it. The one file that no Skill can omit is `SKILL.md`. It opens with YAML frontmatter, a block of key-value pairs fenced by `---` lines, and continues with a Markdown body:

```markdown
---
name: your-skill-name
description: Brief description of what this Skill does and when to use it
---

# Your Skill Name

## Instructions
[Clear, step-by-step guidance for Claude to follow]

## Examples
[Concrete examples of using this Skill]
```

Two frontmatter fields are required: `name` and `description`. The body typically carries a title, an Instructions section that walks Claude through the work step by step, and an Examples section that shows the Skill in concrete use.

The `name` field is a short identifier. It can run to 64 characters, and its alphabet is restricted to lowercase letters, numbers, and hyphens. XML tags are not allowed in it, and neither are two reserved words, `anthropic` and `claude`. A name such as `pdf-processing` satisfies every rule.

The `description` field allows more room, up to 1,024 characters, but it cannot be empty and it shares the ban on XML tags. It has a content requirement as well: it must say what the Skill does and when Claude should use it. The custom `pdf-processing` Skill shows both halves in its description: "Extract text and tables from PDF files, fill forms, merge documents. Use when working with PDF files or when the user mentions PDFs, forms, or document extraction." The first sentence names the capability, and the second names the situations that call for it.